Picking a `using` directive for a Messages call to Claude in C# starts with the feature's endpoint. The memory tool is non-beta in Anthropic's official C# SDK, so its request uses non-beta types from `Anthropic.Models.Messages` and goes through `client.Messages.*`. Task budgets are beta, so that request takes its types from `Anthropic.Models.Beta.Messages` and is sent through `client.Beta.Messages.*`.

```csharp
// Memory tool request, sent with client.Messages.*
using Anthropic.Models.Messages;
```

```csharp
// Task budget request, sent with client.Beta.Messages.*
using Anthropic.Models.Beta.Messages;
```